A travel coordinator tells her administrator, Kofi, that Claude's browsing now behaves differently on booking sites that ask visitors to prove they are human. Kofi wants to know whether an organization setting moved. He queries the Claude Compliance API at `GET /v1/compliance/activities` and looks through the `updates` array of each `ClaudeOrganizationSettingsUpdated` activity for the type `browser_captcha_attempts_enabled`. That entry records a change to the setting that lets members have Claude try to get through websites' CAPTCHAs and other human checks in its browsers.

```json
{"type": "browser_captcha_attempts_enabled", "previous_value": null, "current_value": false}
```

`current_value` and `previous_value` are booleans or null. When `previous_value` is null, the setting had not been set for the organization, so the default applied. Kofi's notes should say "default" for that earlier state instead of recording it as `false`.